Claude for Excel is not currently eligible for zero data retention (ZDR). Anthropic lists it among the products left uncovered by Legacy ZDR, the legacy zero data retention arrangement in which prompts and responses are not stored at rest after the API response is returned, except where needed to comply with law or combat misuse. Because the status is a current one, the latest eligibility information should come from your contract terms or your Anthropic account representative.